A product manager at a recruiting-software company asks a newly hired developer to "go set up the workspaces" so that the company can offer zero data retention (ZDR) on Claude's Covered Models. The developer has no list of customers and doesn't know what role his account holds.

Both gaps need closing before the work starts. The platform must confirm which of its customers are eligible for ZDR, since each Covered Model request is routed according to that customer's eligibility. The person doing the setup must also sign in to the Claude Console as an organization Admin or Owner. If the developer holds neither role, someone who does should handle the setup. The Platform Zero Data Retention terms at portal.anthropic.com are accepted first, and these steps apply to Legacy ZDR.